Fundraisers at a regional museum have asked Dana, who administers the organization's Blackbaud Marketplace apps, to let them query Raiser's Edge NXT from Claude. She wants to know what falls to her on the Blackbaud side. The feature they are after is the Blackbaud connector in Claude, and a Blackbaud marketplace admin has three steps. First, she navigates to the Claude for Blackbaud app in the Blackbaud Marketplace. Second, she connects it to the museum's Blackbaud environment. Third, she approves the scopes, meaning the access permissions, for constituent data and event data. Constituents are the donor records in Raiser's Edge NXT. Organization owners and individual users in Claude have their own separate setup steps, which they carry out in Claude's connectors directory.